The general `catch` clause handles API errors that Claude for Foundation Models (beta, Swift) does not map, such as an invalid request or a permission error. Their type is not public, so read `localizedDescription` for the API's message. Place this clause after the specific ones.

```swift
do {
  let response = try await session.respond(to: prompt)
  print(response.content)
} catch ClaudeError.missingCredential {
  // Prompt for a Developer API key.
} catch let error as LanguageModelError {
  // Rate limits, timeouts, guardrails, .contextSizeExceeded, decoding.
} catch {
  // Other ClaudeError cases, other API errors, transport errors.
}
```